Owen's formatter plugin lives in one GitHub repository with a `stable` branch and a `latest` branch. He wants cautious teammates on the first and volunteers on the second, and he needs to know what to write.

In Claude Code he publishes two marketplace catalogs as release channels. Each is a `marketplace.json` with its own `name`, and the plugin entry differs only in `ref`, the branch or tag to install from.

```json
{
  "name": "stable-tools",
  "owner": { "name": "Your Org" },
  "plugins": [
    { "name": "code-formatter", "source": { "source": "github", "repo": "your-org/code-formatter", "ref": "stable" } }
  ]
}
```

```json
{
  "name": "latest-tools",
  "owner": { "name": "Your Org" },
  "plugins": [
    { "name": "code-formatter", "source": { "source": "github", "repo": "your-org/code-formatter", "ref": "latest" } }
  ]
}
```

Users who add `stable-tools` install `code-formatter` from `stable`, and users who add `latest-tools` install it from `latest`. The two branches need different `plugin.json` versions, or no `version` at all, so that updates are detected.